**I'd like a notification whenever members start getting a different version of one of our Claude Enterprise plugins. What should trigger it?**

Use `claude_plugin_served_version_updated` from the Compliance API Activity Feed. The served version is the version of a plugin that members receive, and the feed emits this event when it changes. Both directions count: promoting a newer version and rolling back to an earlier one.

In the Plugins API, you choose the served version with `POST /v1/organizations/plugins/{plugin_id}`. The plugin and version IDs in the event are the same ones that the API returns, so your notifier can look them up directly. A write that leaves the served version as it was changes nothing, and therefore records no event.